Alan Cowen collaborated with the affective computing teams at Google and Facebook before he founded Hume AI. Anthropic's Hume AI case study says he advocated there for integrating deeper emotional understanding into AI models. In Cowen's own words, "I was an early advocate within those organizations for building empathy into AI models."